The sample Clinical Trial Protocol skill and the Clinical Trials connector are both required for drafting a clinical trial protocol with Claude. The connector searches ClinicalTrials.gov. The skill needs two capabilities in order to work: code execution and web search. Users should review the skill's README section before they use it. Both additions come on top of the drug files and protocol template that the team attaches.